Users of a recipe chatbot stare at a blank screen until the whole answer arrives. The Python developer behind it wants words to appear as they are generated, without writing code to stitch fragments into a finished message.

The Claude API's optional `stream` boolean makes the response arrive incrementally as server-sent events:

```json
{"stream": true}
```

When `stream` is `true`, the SDKs return a raw event stream, which leaves the assembling to the developer.

In the Python SDK, as in the TypeScript and Ruby SDKs, the recommended way to stream is `messages.stream()`. That method sets `stream` automatically and accumulates the events into the final message. The chatbot gets its text incrementally and still ends up with a complete message.